The retired scope `read:compliance_org_settings` authorizes no Claude Compliance API request and cannot be selected or granted when a key is created. A Compliance Access Key that carries nothing else gets this 403 `permission_error` on each call to `GET /v1/compliance/organizations/{organization_id}/settings`:

```text
Missing required scopes. Got: ['read:compliance_org_settings'] Needed one of: ['read:compliance_org_data', 'read:org_audit']
```

The scopes after `Needed one of:` are the ones that the endpoint accepts.